**`count_tokens` and server tools**

The `count_tokens` method of the Claude API rejects server tools such as the tool search tool, so it cannot size a request that includes one. The workaround is to send a real request through `client.messages.create` with `max_tokens=1` and read the billed input from `usage.input_tokens`. In this Python SDK example, `client` is an `anthropic.Anthropic()` instance, `MODEL` and `SYSTEM_LEAN` are your model string and system prompt, and `deferred_tools` is a tool list containing the tool search tool:

```python
usage = client.messages.create(
    model=MODEL,
    max_tokens=1,
    system=SYSTEM_LEAN,
    tools=deferred_tools,
    messages=[{"role": "user", "content": "Review claim CLM-001."}],
).usage
print(usage.input_tokens)
```